Tasting notes arrive at a wine importer in Italian, and a Claude Sonnet 5.6 tool rewrites them for shop shelves in Japan. The prompt names no languages, and the Tokyo buyer finds the results stiff.

The first best practice for multilingual content with Claude is to provide clear language context. Claude can detect the target language automatically, but stating the input and output languages explicitly improves reliability. For better fluency, the prompt can also ask for "idiomatic speech as if it were a native speaker."

Both changes fit in the system prompt of the Messages API request:

```text
The tasting notes are in Italian. Rewrite them in Japanese,
using idiomatic speech as if it were a native speaker.
```

The first part settles what comes in and what should go out, and the closing phrase targets the stiffness that the buyer noticed.